**Q: What address and port does the Claude apps gateway use by default? Also, can it serve HTTPS by itself?**

Both are set in the `listen` block of `gateway.yaml`. The Claude apps gateway binds to `host`, which defaults to `0.0.0.0`, on `port`, which defaults to `8080`. It can terminate TLS itself if you supply PEM paths in the optional `tls.cert` and `tls.key` fields:

```yaml
listen:
  host: 0.0.0.0
  port: 8080
  public_url: https://gateway.example.com
  tls:
    cert: /etc/gateway/cert.pem
    key: /etc/gateway/key.pem
```

The example includes `public_url` because boot fails without it whenever `host` isn't a loopback address, and that includes the default `0.0.0.0`.